# Troubleshooting the Claude Team plan for scientists

The entries below cover workspaces on the Claude Team plan for scientists, Anthropic's discounted Claude Team plan for verified academic and non-profit research groups.

## Claude Science isn't available to the group

Claude Science is part of this plan, so no upgrade is required. Check whether it has been turned on. An Owner or Primary Owner needs to enable it in Organization settings > Claude Science.

## The price changed and nobody in the lab changed it

Check whether the workspace was already on the discounted Team plan before August 27, 2026. Such a workspace moves to the new pricing automatically for billing charges after August 27, 2026, with no action needed. Any seats added after that date are also billed at the new pricing. The workspace admin gets an email with the details.

## A standard Team plan didn't move to the discounted price

The automatic move covers only workspaces that had the discount before August 27, 2026. It does not cover a standard Team plan receiving the discount for the first time. In that case, first complete the application flow to verify eligibility, then apply the discounted pricing to a plan you manage in Settings > Account under Program verifications.

## An email says the group may return to standard Team pricing

Look at how long the group has been idle. After 90 days with no activity, Anthropic may return a group to standard Team pricing so that discounted seats go to active researchers. Anthropic emails the workspace admin before making that change.